An animation studio's upload checker looks for a watermark string inside documents, yet the messages it receives about each upload hold no bytes to search. It runs behind a proxy with a small request body cap.

Inference hooks in Claude Enterprise sends an AI security server a file frame for each covered upload when **Check files** (beta) is on, and by default the frame omits the content. **Send file content**, available only while **Check files** is on, adds the whole file where the upload route can send it, which can include parts the app doesn't show. This checker does need the bytes, so the switch fits, on one condition: the server must accept request bodies up to 64 MiB, or the developer must lower **Largest file size (MB)** until file frames fit through the proxy.